The Claude for PowerPoint add-in does not run on these PowerPoint versions:

- PowerPoint 2016 and 2019, perpetual or volume license
- PowerPoint on iPad
- PowerPoint on Android
- Older builds of Microsoft 365 PowerPoint below the SharedRuntime threshold

It does run on PowerPoint on the web, on Windows with a Microsoft 365 subscription at build 16.0.13127.20296 or later, and on Mac at version 16.46 or later with macOS 13.3 or later.